Midway through filling out a tool call that creates a shipping label, claude-sonnet-5-6 refuses. The logistics app shows a half-built label preview, and its developer wonders whether the backup model can help at such a point.

It can, when the request combines server-side fallback (a fallback model steps in after a refusal) with Resumable Messages, a Claude Platform beta enabled by the header `resumption-2026-10-08`. With both in use, a refusal inside a tool call can fall back.

The complete blocks from the model that refused stay in `content`. The incomplete block doesn't, so the app clears the half-built preview from its display. The app later sends every complete block back as received. The API skips each tool call with no result that precedes a `fallback` block in the same `assistant` message, and the app must not run such a call.